Enabling data sharing for Claude Opus 5.6 (Anthropic's access to your prompts and the model's responses) takes an extra action in certain projects on Claude Models on Google Cloud (Google managed). The action is filing a support case, and the case goes to Google Cloud with a request to allow data sharing. It applies when the project is protected by a service that blocks such sharing by default: VPC Service Controls.